Customer data that is never shared across tenants and never used to train models: this is how Anthropic's case study describes data handling on one Claude-based security platform. Each customer gets its own dedicated single-tenant environment, and that environment is SOC2-compliant. The platform is the AI-native protection product of Artemis, a North American cybersecurity startup serving enterprise security teams.